**What would a team of agents doing private equity due diligence over MCP actually look like?**

Anthropic's financial services guide to building autonomous AI agents sketches an example with four agents. MCP is Model Context Protocol, Anthropic's open framework for linking agents to external tools, applications and data.

- The **Market Analysis Agent** connects to a FactSet MCP server and gathers sector trends and comparable transactions.
- The **Financial Modeling Agent** reaches internal data warehouses through enterprise MCP servers and builds valuation models.
- The **Risk Assessment Agent** queries compliance databases and regulatory feeds to spot potential issues.
- The **Synthesis Agent** aggregates what all the specialists found and generates investment committee materials.

The guide offers this workflow as an illustration of specialized agents collaborating.